A developer who wants a refused Claude request tried again on a different model, with only one response coming back, can have the API perform that retry. The capability is in beta on the Claude API and on Claude Models on Google Cloud (Anthropic managed), and its beta header is `server-side-fallback-2026-07-01`. The name of this feature is server-side fallback.